For Claude Opus 4.7, turning off thinking through the Messages API is available on all supported platforms but one. It works on the Claude API, Amazon Bedrock, Amazon Bedrock (bedrock-runtime), Claude Platform on AWS, Claude Models on Google Cloud (Anthropic managed and Google managed) and Microsoft Foundry (hosted on Anthropic). The gap is Microsoft Foundry (hosted on Azure), where Opus 4.7 is not listed for the feature.